Client-side fallback, the Claude SDK middleware that retries a refused request on the next model in a list, is offered in beta on seven platforms. They are the Claude API, Amazon Bedrock, Amazon Bedrock (bedrock-runtime), Claude Platform on AWS, Claude Models on Google Cloud (Anthropic managed), Claude Models on Google Cloud (Google managed), and Microsoft Foundry.